**Q: Should I machine-translate user input to English before sending it to Claude, then translate the reply back?**

You generally don't need to start from that design. Multilingual support is a listed feature of Claude Platform: Claude works in many languages, and its performance in them is strong relative to English. You can send the user's message in the language it was written in.

Read the claim precisely, though. "Many languages" is not every language, and "strong relative to English" is not a promise of identical results. Try Claude on real samples in the languages your users write, and decide from those results whether a translation layer adds anything.